**Q: I just started Claude Academy's "Introduction to Model Context Protocol" course. What's the project I'm supposed to work in, and how do I get it running?**

The lessons build on a starter project, `cli_project.zip`, which you download from the lesson on defining tools. It is a command-line chatbot that includes an MCP client and an MCP server, and the server code lives in `mcp_server.py`.

To set it up, extract the archive, open the folder in your editor, and put your Anthropic API key in the `.env` file. Then install the dependencies with uv, which is recommended, or with pip. The project's README has the setup instructions.

The project runs on version 1 of the MCP Python SDK, and its setup installs that version. A finished copy, `cli_project_COMPLETE.zip`, is available for checking your work.